A genomics lab's assistant submits sequence alignments to a cluster, where the longest takes about 40 minutes. Now and then a node dies and a job never reports back. Claude has already told the scientist that the work is in progress and finished its reply, so the server process just sits there.

With async tools on the Claude API, on models that support them, a slow custom tool call stays open after its running result (`"status": "running"`), and Claude can end its turn in the meantime. The waiting that follows belongs to the application, which sets its own limit on how long it lasts. That limit should be longer than the slowest tool takes, so the lab might choose an hour. When it passes, the application ends the calls that are still running.

The wait tool's `max_wait_seconds` describes a single wait call, and no wait call exists in this situation.